A chess-coaching bot sends a student's game to an agent, then connects to listen for the commentary. Now and then the notes on the opening moves are absent from what the student sees.

The order of the two calls is the problem. A Claude Managed Agents event stream delivers only events that occur after it opens, so anything emitted between the send and the connection is not delivered on it. The stream-first pattern reverses the order: open the stream, then send the message while it is live. In Python:

```python
with client.beta.sessions.events.stream(session_id=session.id) as stream:
    client.beta.sessions.events.send(
        session_id=session.id,
        events=[{"type": "user.message", "content": [{"type": "text", "text": "Annotate this game"}]}],
    )
    for event in stream:
        ...  # process events
```

A stream can also fail or end before the turn is over, so the bot should reconnect until it reads the status that ends the turn.